**Resuming after a turn stops at a tool-use or compaction limit**

Sending a `user.message` begins a new turn once a Claude Managed Agents thread (beta, Claude API) has stopped at a limit. The usual sign of such a stop is an idle thread with `stop_reason: retries_exhausted`; for a child thread, termination follows. Idle is not always immediate, because a session that has `async_tools` enabled can keep the thread `running` first. A tool call still waiting on the client can also yield `requires_action` without termination. This behavior follows the `session.error` types `compaction_limit_reached_error` and `tool_use_limit_reached_error`.